**Getting project notes back in front of a long-running agent**

A multi-step agent may need its project notes refreshed as the work goes on. With Claude 4.6 and later models or Claude Mythos Preview, placing the notes in a prefilled final assistant message isn't supported. One option is a tool that contains the notes, which the system exposes, or encourages Claude to use, when a heuristic such as the turn count says so. Another is adding the notes during context compaction. Either approach performs context hydration.